**Worked example: a quarterly sales and spending report**

Suppose an owner has Zoho Books, Ramp and Expensify connected and asks for last quarter's sales by customer, spending by vendor, reimbursements, and expenses lacking receipts. The report-builder skill in Anthropic's Small Business plugin directs Claude to handle it as follows.

*The pull.* All calls leave in one batch. The skill's parallel-pull rule exists because a report often touches four or five systems, and pulling them one after another turns thirty seconds into a two-minute wait.

*Sales.* In Zoho Books, `list_invoices` over the date range with `response_option=3` gives total invoiced revenue, and `customer_id` or `item_id` narrows it. Grouping invoices by `customer_name` yields the customer breakdown, while line `item_name` would yield a product breakdown. Orders that have not been invoiced come from `list_sales_orders`.

*Spending.* `list_expenses` grouped on `vendor_name` gives the vendor view, and `account_name` is the alternative grouping. Ramp and Expensify contribute card spend, categories and receipts, and they can catch spend that has not yet hit the books.

*Reimbursements.* Both Ramp and Expensify hold them, so one is chosen as the source. If Expensify is picked, the report says so, and Ramp supplies only detail that it uniquely holds. The skill applies the same rule to payment processors.

*Missing receipts.* Expensify's read-only search filters on receipt substantiation, so "expenses over USD 75 with no receipt attached" can be run directly. The same search reaches expense reports, individual expenses, invoices, trips, category-grouped totals and approval-state statuses.

*A failure.* If the Ramp call fails, the owner is not interrupted mid-stream. The failure is recorded internally and listed in the report appendix.